Without calling the Safety Cases API, a team can still tell Anthropic that it investigated a Safety Case and report the outcome. In Enterprise Frontier Safeguards (beta), it writes JSON to the Case bucket, named after the case's `rvc_` ID. For case `rvc_01Hq3Zt8KpWv5NcR2yLbXs7D` on Amazon S3, the object is `review-responses/rvc_01Hq3Zt8KpWv5NcR2yLbXs7D.json`. Google Cloud Storage puts an `<organization ID>/` folder in front of that path. The filename's ID and the `case_id` field have to match. This object is the response file.